A freelance designer builds client sites in a visual, no-code editor and spends much of the afternoon clicking through panels. She already talks to Claude about her projects and wonders whether she could do the building from that conversation too. If her editor is WeWeb, the Claude marketplace has a plugin for it, listed at claude.com/marketplace/plugins/weweb with the line "Build your WeWeb projects using Claude." According to the listing, WeWeb MCP lets users use all the features of WeWeb's no-code editor through Claude. The listing page has an "Add to Claude" button, which opens in a new tab. It also names the plugin's tools, among them createPage, addSection, createClass, createTableView and createApiBackendWorkflow, which cover pages, styling, tables and workflows.